# Prompt patterns for Claude Code cloud sessions, compared

A Claude Code cloud session runs on cloud infrastructure against a GitHub repository while you are away, so the prompt has to contain what Claude needs to finish. Three kinds of task show different ways to achieve that.

## Backend change: let tests define success

With test-driven development (TDD), Claude writes tests for the expected behavior, implements code to pass them, and uses test failures to find and fix problems unsupervised. A prompt for rate limiting on `/api/search` lists measurable rules: allow 100 requests per minute per API key, return status 429 when the limit is exceeded, reset limits after 60 seconds, and track different API keys independently. It closes with:

```
Use a TDD approach: write comprehensive tests first, then implement the rate limiting logic to pass them.
```

## Changelog: let the commit history supply the content

Claude can review commits independently and follow your existing changelog format. The prompt names the file (CHANGELOG.md), the range (commits on the main branch since the v2.3.0 tag), the four sections (Added, Changed, Fixed, Removed), and the detail required for each entry (its commit hash).

## Refactor: let boundaries limit the work

Extracting code, splitting large files, and organizing module structure suit the cloud when the scope is clear, because mid-task guidance is then unlikely to be needed. A prompt for an 800-line `UserService` class names its three replacements, `UserAuthService`, `UserProfileService`, and `UserPreferencesService`, and ends with:

```
Ensure all tests still pass.
```

The test suite lets Claude verify that nothing broke.

| Task | What guides Claude |
|---|---|
| Rate limiting | New tests, written first |
| Changelog | Commit history and existing format |
| Service split | Named boundaries and the test suite |